**Why type and status aren't a one-to-one pair for client errors**

Error-handling code for the Claude API shouldn't infer "status 400" from the error type alone. A badly formatted request, or one with faulty content, does get a 400. But a response with a 4XX status that is missing from the API's list of errors may carry the very same type. In both cases the type is `invalid_request_error`.